Marketing Brain - SaaS, eCommerce & Sales, a Claude marketplace plugin offering marketing expertise, is described by its publisher Poptin as leaving the user with three things. The listing words it this way: "Leave with one priority, what to skip, and a test you can measure." This outcome is Poptin's own claim about the plugin.